Top-level `id` and `data.id` share a key name in Claude Managed Agents webhooks but refer to different things. The first looks like `whe_9d5c1f7e...`, names the event, and equals the `webhook-id` header. The second holds the ID of the resource, such as `session_01XYZ...`, and is deprecated; `data.session_id` is the field to use for fetching a session. Both are visible in this trimmed payload:

```json
{
  "id": "whe_9d5c1f7e...",
  "data": {
    "id": "session_01XYZ...",
    "session_id": "session_01XYZ..."
  }
}
```